`Anthropic::Client` is the class through which the Anthropic Ruby SDK talks to the Claude API. It becomes available after two steps. First, the gem is installed from a shell:

```bash
gem install anthropic
```

Second, the program loads the gem and creates an instance:

```ruby
require "anthropic"

client = Anthropic::Client.new
```

The install command and the `require` line both use the lowercase word `anthropic`, while the Ruby constant is capitalized as `Anthropic`.